**Q: We cache our MCP App's election key in `localStorage` under the tool-call ID, and it works on claude.ai. I assume Claude iOS behaves the same way?**

It doesn't when a stored conversation is rehydrated. In that case on Claude iOS, `hostContext.toolInfo.id` is `undefined`, so there is no stable per-instance value to use as a cache key. Your widget should detect the missing ID and skip the `localStorage` cache of its election key, the server-minted value that decides which widget copy stays live. With the `App` class from `@modelcontextprotocol/ext-apps`, in TypeScript:

```ts
const toolId = app.getHostContext()?.toolInfo?.id;
const useCache = toolId !== undefined;
```

On claude.ai on the web, the ID can stay the same when a widget loads again, which is why the cache helps there. Even so, it is only an optimization.